Setting up Claude Code under the unified HIPAA configuration, a Claude Enterprise organization setting, follows an order tied to the moment the configuration is applied. Beforehand, prepare developers' computers, beginning with a backup of local work. Once it's applied, confirm the configuration on a computer and then check which cloud features stayed on. Wait at least 1 hour after it's applied before turning on cloud sessions and Remote Control, a step needed only if the organization plans to use them.